`metadata`, `display_name`, `created_at` and `updated_at` are descriptive fields in the example response of Retrieve a Vault, the beta Claude API endpoint that fetches a Claude Managed Agents credential vault. `metadata` is a key-value object, `display_name` is a human-readable name, and the other two are timestamps. This excerpt shows their example values:

```json
{
  "created_at": "2026-03-15T10:00:00Z",
  "display_name": "Example vault",
  "metadata": {
    "environment": "production"
  },
  "updated_at": "2026-03-15T10:00:00Z"
}
```